An apartment-search startup opens in a new city every quarter and gives each city its own Claude API workspace. Today someone creates the workspace by hand, then runs Terraform for the agents. The team wants both steps in code.

With Anthropic's Terraform provider, the pattern is a pair of configurations. The first creates the workspace plus a Workload Identity Federation rule for it, which lets a CI job exchange its identity token for short-lived access. The second runs with a credential for that workspace and manages the Managed Agents resources. They can't be merged, because the provider authenticates before planning and the credential determines the workspace.

In the second configuration, set `workspace_id` in the provider block. The provider then stops if the credential acts in some other workspace. One exception applies: for a personal or service account key scoped to the organization, `workspace_id` chooses the workspace instead.